A landscape gardener has just heard that she can ask questions from her wrist, and she wants to try it before tomorrow's job. She has an Apple Watch and an iPhone with the Claude app installed, but she doesn't know which device to pick up first.

Anthropic's instructions for Claude for Apple Watch begin on the phone. First, she updates Claude on her iPhone. Next, she opens Claude on the watch, keeping the iPhone nearby, so she brings the phone along instead of leaving it in the van. From there she can start a new voice conversation or approve actions. If Claude doesn't appear on the watch, she installs it from the Watch app on her iPhone.